**A customer contacts you quoting an error code**

Developers using Claude Platform OAuth linked billing, which is in beta, may hear from a person who was told during linking to get in touch and pass along a code. `auth.claude.com` makes that request when the organization the person selected is already connected to the app through a different user profile. It does so before the person is redirected back to the app. The code they were given is `user_profile_already_linked`.